Moving Claude for iOS to its newest version takes one final tap once the App Store's pending updates are on screen. Those updates appear after you select your photo or "My Account" at the top and scroll down. The control to tap is labeled "Update" and sits beside Claude for iOS. Update timing belongs to the IT team instead when an organization on an Enterprise plan installed the managed version, Claude for Intune, through Intune.